**Q: I'm used to writing `anthropic.NewTextBlock("...")` for message content in Go. How do I construct a search result so that `NewUserMessage` will take it?**

You can build it as a union struct literal. In the Anthropic Go SDK for the Claude API, `anthropic.ContentBlockParamUnion` represents a content block, and its `OfSearchResult` field selects the `search_result` kind, which carries text you retrieved for Claude to cite. That field takes a pointer, so keep the `&`:

```go
block := anthropic.ContentBlockParamUnion{OfSearchResult: &anthropic.SearchResultBlockParam{
    Source:    "https://docs.example.com/auth",
    Title:     "Authentication",
    Content:   []anthropic.TextBlockParam{{Text: "Send the API key in the Authorization header."}},
    Citations: anthropic.CitationsConfigParam{Enabled: anthropic.Bool(true)},
}}
```

Pass `block` to `anthropic.NewUserMessage` as an argument, next to any block made with `anthropic.NewTextBlock`. The inner `anthropic.SearchResultBlockParam` holds the data, and the outer union makes it message content.